A freight-brokerage company runs an internal assistant on Claude Models on Google Cloud (Anthropic managed). Its platform lead accepted the terms for Enterprise Frontier Safeguards (EFS), which is in beta, yet the organization still has no access.

Accepting the terms meets only one of two conditions. Anthropic must also hold a record that the organization doesn't process protected health information (PHI). The record can be created in two ways. If the Verification Portal asks about PHI, follow its prompts. If it never asks, request that your Anthropic account team add the record.

The record has a consequence: it rules out HIPAA readiness for that organization. A company with both a Business Associate Agreement (BAA) with Anthropic and Legacy Zero Data Retention (ZDR) shouldn't make this confirmation for its current organization, and should use EFS in a new one.